**Which tag value receives a piece of usage**

Work done inside a claude.ai project is counted under the tag value that the project carries, for example its cost code. Work done in a chat or in a Claude Code or Cowork session that belongs to no project is counted under the value set on that chat or session. This is the attribution rule of Usage and Cost Analytics API reports with chat and session tags, a beta feature for eligible Claude Enterprise organizations.